Identical pricing does not make a model a drop-in replacement. The model that Anthropic released on April 16, 2026 kept the $5 / $25 USD per MTok (million tokens) rates of Claude Opus 4.6, yet it came with API breaking changes and an updated tokenizer, which is why the migration guides should be reviewed first. That model is Claude Opus 4.7, Anthropic's most capable at the time for agentic coding and complex reasoning.